Ingrid, a field consultant, often works on trains and at client sites where her company's git server is unreachable. Each time, Claude Code tries to download the team's private plugin marketplace again, and she would rather it left her local copy alone.

By default, when the background auto-update check (the unattended look for new commits after a session starts) can't reach or authenticate to the remote, Claude Code attempts a fresh clone. An environment variable changes that:

```bash
CLAUDE_CODE_PLUGIN_KEEP_MARKETPLACE_ON_FAILURE=1
```

Once Ingrid sets it, Claude Code keeps the existing checkout and doesn't attempt the re-clone after such a failure. Her plugins keep working from the last synced state. The variable concerns checks that fail to reach or authenticate to the remote. A check that finds new commits still leads to a new clone.